**Copied a "must contain a digit" regex into my strict tool, got `Invalid regex in pattern field: ...`. No typo that I can see?**

*The pattern is `^(?=.*\d).+$`.*

A typo is only one of the triggers. The Claude API returns this error when the `pattern` of a strict tool (one defined with `strict: true`) has a lookahead, a lookbehind, or a syntax error. Your `(?=.*\d)` is a lookahead, so the request fails even though the expression is well formed.

Remove any lookahead or lookbehind, and fix any syntax errors that remain. Your rule can be written without a lookahead:

```text
^.*\d.*$
```

While rewriting, avoid backreferences, word boundaries and large `{n,m}` ranges, which cause the separate error `Unsupported regex feature in pattern field: ...`.